**Q: After an `org:admin` sign-in to our Claude Console organization, I activated my `default` profile again but stayed in the same shell. Calls from there still act as admin. Bug?**

No, the environment variables explain it. Two of them decide which credential Anthropic's SDK and the `ant` CLI send. If `ANTHROPIC_API_KEY` is set, both clients use that key and pass over the token. With the key variable unset and the token exported as `ANTHROPIC_AUTH_TOKEN`, every call from that shell carries the token, and the active profile makes no difference. Your shell is in the second state, because the sign-in ran these lines:

```bash
unset ANTHROPIC_API_KEY
export ANTHROPIC_AUTH_TOKEN=$(ant auth print-credentials \
  --profile admin --access-token)
```

To stop sending the admin token, unset `ANTHROPIC_AUTH_TOKEN` or close the shell.